Kwame writes TypeScript in WebStorm on a Mac at work and on Linux at home. Whenever he wants Claude Code to look at part of a file, he types the path by hand and checks the gutter for line numbers, often with typos.

The Claude Code plugin for JetBrains IDEs has a file reference shortcut for this. Pressing `Cmd+Option+K` on Mac, or `Alt+Ctrl+K` on Linux and Windows, inserts a file reference like this one:

```text
@src/auth.ts#L1-99
```

A second shortcut, quick launch, opens Claude Code straight from the editor: `Cmd+Esc` on Mac and `Ctrl+Esc` on Windows or Linux. The Claude Code button in the IDE's interface does the same for mouse users. Kwame's pairs are `Cmd+Esc` with `Cmd+Option+K` at the office, and `Ctrl+Esc` with `Alt+Ctrl+K` at home.